**I'm new to administering Claude Enterprise and was handed the job of launching the unified chat and Cowork experience. Is there a sensible order to do this in?**

There is a recommended sequence. Bring in your IT, security, and procurement teams, and complete your security review. Start small, either in your sandbox organization if you have one or with a pilot group granted access through a role. Before you turn on Chat and Cowork unified (the admin setting for this experience), review four groups of settings: network egress, connectors, sharing, and Computer access. Once the pilot is running, monitor usage and gather feedback for two to four weeks, and then expand to more members in waves.